A developer working in WSL (Windows Subsystem for Linux) tries to install Claude Code with `npm install -g`, and npm stops with an OS or platform mismatch. The repair takes two commands in order, and `sudo` should not be used. The first sets npm's `os` value to Linux, and the second forces the install:

```bash
npm config set os linux
npm install -g @anthropic-ai/claude-code@latest --force
```

Native-installer setups are unaffected by these WSL npm problems. People on npm 12 should follow the npm 12 route instead, which means using the native installer or allowing Claude Code's install scripts, because that npm version skips them by default.